**Q: With this Manual-mode command review in Claude Desktop on 3P, what information leaves the machine, and who gets it? I assumed only AWS, since we pay through AWS.**

Billing goes through your AWS account, but Claude Platform on AWS is operated by Anthropic, and your users' conversations are sent to Anthropic.

As for the content: in Claude Desktop 19.39161.1 or later, a Claude-tab session in **Manual** mode asks the inference provider to review Claude's shell commands and sub-agents. Every request in such a session carries a description of the session, including details like folder paths and a user name. The recipient is the inference provider, which in your setup is Claude Platform on AWS. If AWS must be your sole data processor, use Amazon Bedrock.